Claude in Slack, Anthropic's earlier Slack integration, switched over to the new Claude Tag experience on August 3, 2026. Claude Tag lets people tag @Claude into a Slack conversation and give it work to do. An organization connecting Claude and Slack should use Claude Tag, which is in beta for Team and Enterprise plans, and one that used the earlier Claude in Slack has a migration path to it.